To express how Zoom Video SDK usage moved between two months, the formula is (current participant-minutes − previous month's participant-minutes) / previous month's participant-minutes × 100. Participant-minutes are the summed session durations of all participants. Applying `.toFixed(1) + '%'` turns the number into a string with one decimal and a percent sign:

```javascript
(
  (usage.totalParticipantMinutes - previousUsage.totalParticipantMinutes) /
  previousUsage.totalParticipantMinutes * 100
).toFixed(1) + '%'
```

The Zoom plugin's minutes-calculation guide, in the anthropics/knowledge-work-plugins repository, returns this value as `monthOverMonthChange` from its `getUsageDashboard()` example.